**"Document plugin structure" and "Integrate with plugin components"**

"Document plugin structure" and "Integrate with plugin components" are the third and fourth best practices for Claude Code plugin commands in the plugin-dev plugin's command-development reference (`plugin-features-reference.md`, anthropics/claude-plugins-official). Documenting structure means explaining required files, documenting script purposes and clarifying dependencies. Integrating with components means referencing agents for complex tasks, using skills for specialized knowledge and coordinating with hooks when relevant.